**Q: I'm sketching out a new agent project and comparing the Messages API with Managed Agents. We still have months left on a contract that puts our Claude requests at the front of the line. Will that perk apply whichever one I pick?**

It applies to only one of them. The contract you're describing is a Priority Tier commitment, part of the Claude API's legacy service tiers feature, and service tiers are not available in Managed Agents. Work you run there can't use Priority Tier.

The Messages API is the API with service tier support. If prioritized handling matters for this project, Messages API requests to the model version named in your commitment can use it through your contract end date. Priority Tier commitments are no longer for sale; for guaranteed capacity, contact Anthropic sales.